**Reference ranges for the weighted average cost of capital**

A range of 7-10% applies to mature or stable companies, 10-14% to tech or high-growth companies, and 8-14% to typical companies. Each is a benchmark for WACC, the weighted average cost of capital, used to judge whether the rate in a discounted cash flow valuation is plausible. The three ranges are those of the initiating-coverage skill in the anthropics/financial-services repository, where they make up the sixth Task 3 sanity check, named WACC Reasonableness.